**Q: My understanding is that Anthropic's synthesize-research skill works through a fixed sequence of five steps and ends with a review. Is that right?**

Yes. The synthesize-research skill in the product-management plugin of anthropics/knowledge-work-plugins lays out a five-step workflow for Claude:

1. Gather research inputs.
2. Process the research.
3. Identify themes and patterns.
4. Generate the synthesis.
5. Review and extend.

Writing the synthesis is the fourth step, so it comes only after Claude has collected the material, extracted details from each research source and grouped observations into themes. In the fifth step, Claude asks whether any findings need more detail or different framing and offers follow-up work.